**My understanding is that the Employment Counsel plugin's investigation-memo skill only puts a privilege label on the finished memo, and early drafts go unmarked. Correct?**

No, the instruction covers everything the skill produces. The investigation-memo skill in the `employment-legal` plugin, from Anthropic's claude-for-legal repository, instructs that all of its output be marked:

PRIVILEGED AND CONFIDENTIAL — ATTORNEY WORK PRODUCT

Since `/employment-legal:investigation-memo` both drafts the first cut of the memo from the investigation log and updates an existing draft, the marking applies to first drafts and to updated versions alike. The plugin's README says that privilege markers are applied conservatively so nothing waives by accident, and that each output remains a draft for attorney review.